**Code review: moving a service account between workspaces (Anthropic Go SDK, beta)**

The change under review uses `client.Beta.Organization.ServiceAccounts` from anthropic-sdk-go to read a service account, add it to one workspace and remove it from another.

```go
sa := client.Beta.Organization.ServiceAccounts
account, err := sa.Get(ctx, serviceAccountID)
member, err := sa.Workspaces.Add(ctx, serviceAccountID, addParams)
removed, err := sa.Workspaces.Remove(ctx, serviceAccountID, removeParams)
```

**The `Get` call needs a third argument.** Its signature is `Get(ctx, serviceAccountID string, query anthropic.BetaOrganizationServiceAccountGetParams)`, and it calls GET /v1/organizations/service_accounts/{service_account_id}. If you later modify the account, `Update` has a matching shape with `anthropic.BetaOrganizationServiceAccountUpdateParams` and sends POST to that same path.

**The `Add` call is correct.** It takes the service account ID and `anthropic.BetaOrganizationServiceAccountWorkspaceAddParams`, posts to /v1/organizations/service_accounts/{service_account_id}/workspaces, and returns `*anthropic.BetaServiceAccountWorkspaceMember`.

**The `Remove` call passes the wrong ID.** The string argument of `Workspaces.Remove` is the workspace ID, even though `Workspaces.List` and `Workspaces.Add` take the service account ID in that position. Both IDs are plain strings, so the compiler accepts the mix-up. The request is DELETE /v1/organizations/service_accounts/{service_account_id}/workspaces/{workspace_id}, its params type is `anthropic.BetaOrganizationServiceAccountWorkspaceRemoveParams`, and the result is `*anthropic.BetaOrganizationServiceAccountWorkspaceRemoveResponse`.

**Consider reading the memberships afterward.** `Workspaces.List`, given the service account ID and `anthropic.BetaOrganizationServiceAccountWorkspaceListParams`, calls GET /v1/organizations/service_accounts/{service_account_id}/workspaces and returns `*pagination.PageCursor[anthropic.BetaServiceAccountWorkspaceMember]`.

The revised version reads:

```go
account, err := sa.Get(ctx, serviceAccountID, getParams)
member, err := sa.Workspaces.Add(ctx, serviceAccountID, addParams)
removed, err := sa.Workspaces.Remove(ctx, oldWorkspaceID, removeParams)
members, err := sa.Workspaces.List(ctx, serviceAccountID, listParams)
```